**Help-desk chat: Tomás subscribes his company to Claude Platform on AWS**

*Tomás, an engineer, messages his platform team while signing up in the AWS Console for Claude Platform on AWS, the Anthropic-operated way to use Claude through an AWS account.*

**Tomás:** My first submit gave me a banner: "Sign-up failed: Failed to enable OutboundWebIdentityFederation".

**Lena:** Click **Continue** a second time. The IAM enablement can need a moment before it takes effect.

**Tomás:** That worked. Now it says **Sign-up in progress** and nothing moves.

**Lena:** The banner is static and has no progress bar. AWS needs a few minutes to provision the account.

**Tomás:** I followed the emailed setup link and landed on "Signed in as a different account".

**Lena:** Choose **Log out and continue**. It reauthenticates you with the email address you entered. If "Not found" flashes during the sign-in redirect, dismiss it.

**Tomás:** Setup is finished. What do I need before calling the API?

**Lena:** An active AWS account with the subscription, which you now have. You also need the AWS CLI installed and configured, outbound web identity federation enabled, IAM permissions, and a workspace ID. Create the workspace from the AWS Console. Its ID appears under **Workspaces** there on the service page, and in the Claude Console too.

**Tomás:** I ran `aws iam enable-outbound-web-identity-federation` and got `[ERROR] (FeatureEnabled) ... already enabled`.

**Lena:** Despite the word ERROR, that means the setting is on for your account. Move on.

**Tomás:** First call succeeded, but the Usage page in the Claude Console is blank.

**Lena:** Usage data can take a few minutes to show up. Check again shortly.